**I assumed I'd get a callback after each web search so my code could decide whether Claude should search again. Where do I hook in?**

There is no such hook. For server-executed tools like `web_search`, the loop runs inside Anthropic's infrastructure and your application doesn't participate in it. Claude runs a search, reads the results, determines whether another search is needed, and keeps iterating until it has what it needs.

The step-by-step involvement you're picturing applies to client tools, where each call is a round trip through your code. The server-side loop isn't unbounded, though: it has an iteration limit, and reaching it mid-task returns `stop_reason: "pause_turn"`. Control also returns to you early if Claude calls a server tool and a client tool in the same parallel group.